**Q: I've been reading through the initiating-coverage skill in anthropics/financial-services, and my impression is that the forward projections in its report template are just a table of numbers, with no charts. Is that right?**

No, the table comes with both stated assumptions and charts. The equity research report template in Anthropic's initiating-coverage skill lists four kinds of key assumptions behind the forward projections: revenue growth drivers, margin progression, CapEx (capital expenditure) as a percentage of revenue, and working capital. Three charts are also called for. A revenue bridge shows the growth drivers, a margin waterfall shows the path to profitability or margin expansion, and a third chart traces the free cash flow trajectory.